**Compatibility sheet: tool loop with thinking on the Claude Messages API**

**The pattern.** Claude thinks, calls a tool and stops. Your code turns that first response into a second request, and the second request yields the final answer. An answer involving a tool call therefore spans two Messages API requests.

**Status.** Stable.

**Data retention.** Eligible for ZDR (zero data retention), with the exception that restrictions apply to Covered Models.

**Platforms.** All seven listed platforms are marked stable:

- Claude API
- Claude Platform on AWS
- Amazon Bedrock
- Amazon Bedrock (bedrock-runtime)
- Claude Models on Google Cloud (Anthropic managed)
- Claude Models on Google Cloud (Google managed)
- Microsoft Foundry

**Supported models.** Twenty IDs are listed across five families.

| Family | Model IDs |
|---|---|
| Opus | `claude-opus-5-6`, `claude-opus-5-5`, `claude-opus-5`, `claude-opus-4-8`, `claude-opus-4-7`, `claude-opus-4-6`, `claude-opus-4-5-20251101` |
| Sonnet | `claude-sonnet-5-6`, `claude-sonnet-5-5`, `claude-sonnet-5`, `claude-sonnet-4-6` |
| Mythos | `claude-mythos-5-2`, `claude-mythos-5-1`, `claude-mythos-5`, `claude-mythos-preview` |
| Fable | `claude-fable-5-2`, `claude-fable-5-1`, `claude-fable-5` |
| Haiku | `claude-haiku-5-5`, `claude-haiku-4-5-20251001` |

**Reading the sheet.** Two of the IDs end in a date, `claude-opus-4-5-20251101` and `claude-haiku-4-5-20251001`, so copy them in full. Amazon Bedrock has two entries and Claude Models on Google Cloud has two, and each entry carries the stable label on its own.